Amara runs a locksmith business and has little time for back-and-forth. Her site also contradicts itself in places, and she cannot answer everything from memory.

The seo-ai-visibility skill in Anthropic's small-business plugin tells Claude to ask the owner once, in a single batch, and then write. The example list in its content rewrite guide, written for an HVAC company, includes these items:

```
1. Standard tune-up price — the site says USD 89, is that current?
2. Emergency response time you'll actually stand behind
3. Which towns you'll drive to, and which you won't
4. License number as it should appear
5. Year founded — the About page says 2009, the footer says 2011
6. Saturday hours — the site and your Google listing disagree
```

Where an answer does not come back, Claude is to leave a visible gap rather than a guess. "PRICE TO CONFIRM" is fine to hand Amara; a made-up price on a live page is not.